Every value that a developer on a campground-reservation bot pulls out of the `ant` CLI passes through `tr -d '"'`, because selected strings arrive wrapped in JSON quotes. Claude Platform's CLI has a flag that makes the cleanup step unneeded. `--raw-output`, or `-r` for short, prints string results without the surrounding quotes, in the same way as `jq -r`.

It pairs with `--transform`, which picks a field using a GJSON path:

```bash
MODEL_ID=$(ant models retrieve --model-id claude-opus-5-6 --transform id -r)
```

The variable holds `claude-opus-5-6` with no quote characters. A similar-sounding option does something else: `--format raw` prints the response body's raw JSON bytes without auto-paginating. For unquoted strings, the developer wants `-r` or `--raw-output`.